The federation rule ID (`fdrl_...`) and the service account ID (`svac_...`) are the two values to write down when the Claude Console's Connect workload wizard finishes. A workload using Workload Identity Federation passes both, together with the organization ID, each time it exchanges its identity provider's JWT for an Anthropic access token. The workspace ID is an additional, conditional value: include it when the rule covers more than one workspace.